A developer of a court-booking system for tennis clubs is writing mock data for tests. The scheduling agent sometimes runs out of its allowance, and the mock stream must replay what really arrives, in the right sequence.

When a Claude Managed Agents (beta) session reaches its budget, the spend cap set at creation, the event stream delivers:

1. `session.thread_status_idle` with `stop_reason` `budget_reached`, as each thread pauses.
2. `session.usage`, carrying cumulative usage and list cost (spend at public list rates).
3. `session.status_idle` with `stop_reason` `budget_reached`.

The usage event always comes immediately before that session-level idle event, so a test can assert that the two are adjacent. If workflow runs are open, each one that isn't already idle also gets a `workflow_run.status_idle` event, and the mock should include those for sessions that have runs.